The security operations lead at an engineering consultancy already has one server that the firm's other tools report to for data loss prevention (DLP). Now that the firm uses Claude Enterprise, she would like to bring Claude into that program without standing up a second system.

Inference hooks, released by Anthropic in beta on August 5, 2026, supports this. It uses an open, webhook-based protocol with a published schema, meaning the message format is documented. An organization can extend its existing DLP program to Claude by pointing inference hooks at the same server its other tools already report to. Anthropic named Netskope, Palo Alto Networks, Proofpoint and Zscaler as examples, along with an AI security server built in-house. Her existing server would then return the allow or deny verdicts that Claude enforces.